**Q: There's a part of my own analysis that I understand but stumble over whenever I explain it. Should I hide that from Claude and just ask for slides?**

Do the opposite and start there. When you prepare a research presentation in Claude.ai, tell Claude which parts of your research you find hard to explain clearly. Claude can then help you articulate those complex concepts in clear language and with relevant analogies. For a paper on sleep quality and academic performance, you might write: "I struggle to explain the correlation between sleep quality and GPA to a mixed audience of professors and students. Help me say it plainly and suggest an analogy."